The header pair `x-should-retry` and `retry-after` splits the retry decision of the Anthropic Ruby SDK into whether and when. `x-should-retry` is `true` or `false`, and if a Claude API response has it, the SDK follows it in place of the status code. `retry-after` gives the length of the wait between one attempt and the next. If `retry-after` doesn't set that wait, the SDK falls back on a short exponential backoff.